**Identifying a revoked key and its cause in Claude for Government**

To learn which key was revoked, an administrator reads `api_key_id`, `name`, and `partial_key_hint` on the `api_key.revoked` activity. A `reason` of `anthropic_revoke` shows that Anthropic did the revoking, with the explanation given in `detail`. What a key was allowed to read appears in `scopes` on `api_key.created`. Claude for Government release 2026.11.10.2 added all of these fields to Compliance API activities.